# How to Fix Claude's Response Language with the Python SDK

Left alone, Claude works out which language to answer in from the conversation. A production application should name the target language explicitly instead. The system prompt, the standing instruction passed in the `system` parameter of a Messages API request, is the most reliable location, because the instruction stays stable across every turn of the conversation.

**Step 1: Put the language rule in `system`.** This Python SDK call tells Claude Opus 5.6 to answer in French even though the question arrives in English:

```python
client = anthropic.Anthropic()

message = client.messages.create(
    model="claude-opus-5-6",
    max_tokens=1024,
    system="Always respond in French, regardless of the language the user writes in.",
    messages=[{"role": "user", "content": "How do I reset my password?"}],
)

print(message.content)
```

**Step 2: Handle user-selected languages in the same place.** When the application has a language picker, insert the chosen value into the system prompt. Do not count on Claude to deduce the preference from the user's message.

```python
language = "Spanish"  # value from the app's language picker

message = client.messages.create(
    model="claude-opus-5-6",
    max_tokens=1024,
    system=f"Always respond in {language}, regardless of the language the user writes in.",
    messages=[{"role": "user", "content": "How do I reset my password?"}],
)
```

**Step 3: Ask for fluency if the output should sound native.** Claude can detect the target language automatically, but stating the input and output languages that you want makes results more reliable. For more fluent text, add a request that Claude use "idiomatic speech as if it were a native speaker."